Reviewing and verifying every run's actions and logs is standing advice for developers who let Claude control a desktop. One risk that such review addresses is hostile content: webpages and images can embed instructions, and an agent reading the screen may encounter them. Such prompt injection, along with jailbreaks, can affect any frontier AI system. In Claude Platform it is a known vulnerability of the computer use tool, including on models such as Claude Sonnet 5, so the tool's security precautions should be applied as well.